The `axScreenReader` setting in Claude Code, along with `CLAUDE_AX_SCREEN_READER` placed in a settings `env` block, applies only when it comes from user settings, managed settings, or settings passed with `--settings`. The change is recorded in the changelog entry for Claude Code 2.1.307, which notes that it has been in effect since 2.1.305.